**MCP authorization when nobody is there to approve access**

Opening a browser, logging in and granting permission are all steps that need a person. The standard authorization flow of the Model Context Protocol (MCP) requires these steps, because a user has to approve access interactively. A process running with no user present cannot complete them, so the flow breaks down. MCP's answer to this case is the OAuth Client Credentials extension (`io.modelcontextprotocol/oauth-client-credentials`).